TaxAct is a plugin listed in the Claude marketplace at claude.com/marketplace/plugins/taxact. The listing has an "Add to Claude" link for adding the plugin. According to the listing, TaxAct lets users do three things: compare filing costs, estimate their tax refund, and check what documents they need. Its short tagline names two of these: "Estimate your refund, and check what documents you need."